**My dashboard shows our Claude IP ranges, but how can it tell whether they're actually being enforced?**

Look at `enforcement` in the response from the Admin API's IP allowlist endpoint (beta). When the allowlist is on, `enforcement.type` is `enabled` and an `admin_access` object comes with it:

```json
"enforcement": {
  "type": "enabled",
  "admin_access": { "type": "any_address" }
}
```

When it is off, the whole value is `{ "type": "disabled" }`, so don't expect `admin_access` there. That object shows where the people who manage the allowlist can open its settings page: `any_address`, if the page is available to your organization, or `listed_addresses_only`. Check it before your first write to confirm you have a way back in after a bad update, and test `any_address` from outside the list before relying on it.